**Why Tres Finance classification activities get no section of their own**

Classification activities, the system-assigned values such as STAKING REWARDS, are tags in Tres Finance, so they are not to be displayed as a separate category. Claude is told instead to combine them with custom activity labels, which users assign, into a single unified list headed "TAGS". The instruction appears in the transaction profile step of `tres-erp-rule-suggestions`, the ERP rule mapping skill of the TRES Finance plugin for Claude Code.